Two developers on a genealogy research chat disagree during code review. One wants the reuse marker pinned to the end of the long instructions; the other would rather not pick a block by hand at all.

The Claude Go SDK supports both styles of prompt caching.

The first is explicit placement: set `CacheControl` on a chosen block. On the last `System` block, it caches tools and system prompt together.

```go
System: []anthropic.TextBlockParam{{
    Text:         longSystemPrompt,
    CacheControl: anthropic.NewCacheControlEphemeralParam(), // default 5-minute TTL
}},
```

The second is automatic placement: set the top-level `CacheControl` on `MessageNewParams`, which auto-places the marker on the last cacheable block of the request.

The first developer keeps control of the marker's position, while the second hands that choice over. Either way, `resp.Usage.CacheCreationInputTokens` and `resp.Usage.CacheReadInputTokens` are the fields for verifying hits.